Creating Zoom meetings in large numbers raises a second problem beyond volume: the system's record of each meeting has to remain correct when requests are retried, when webhook notifications arrive late and when part of the system is down. A design for such a distributed system appears in the GitHub repository anthropics/knowledge-work-plugins, inside the partner-built Zoom plugin for Claude, under the use case named "High-Volume Meeting Platform".